# Design note: a resource panel for Managed Agents sessions

**Goal.** An internal dashboard shows the details of one resource that belongs to a Managed Agents session. The data comes from Get Session Resource, a beta endpoint of the Claude API.

**Constraint.** The endpoint's response has three possible object types, so the panel cannot assume a single shape. It plans one view for each:

| Object type | View |
|---|---|
| `BetaManagedAgentsGitHubRepositoryResource` | Repository view |
| `BetaManagedAgentsFileResource` | File view |
| `BetaManagedAgentsMemoryStoreResource` | Memory store view |

The third object describes a memory store attached to an agent session. It arrives through the same endpoint as repositories and files, so the memory store view reuses the same request code.

**Repository view.** The layout is based on Anthropic's example response, in which `type` is `"github_repository"`. Three values are shown prominently:

- the `url`, which in the example is `"https://github.com/example-org/example-repo"`
- the `mount_path`, which in the example is `"/workspace/example-repo"`
- the `checkout` object, which in the example is `{"name": "main", "type": "branch"}`

The checkout is an object, so the view reads `name` and `type` from inside it and renders a label such as "branch: main".

**Decision.** The panel selects the repository view when the top-level `type` equals `"github_repository"`. It reads `url` and `checkout` only in that view, because the example that shows those fields is a GitHub repository resource. The file and memory store views are built from the field definitions of their own object types.